A retailer wants Claude to check orders through its in-house API and apply return rules that exist only in its own code. This is custom business logic, an internal API and proprietary data, and the Claude API approach for such work has the developer describe each operation in a schema. The retailer should expect its application to run every call and to keep the agentic loop going, returning a `tool_result` block after each `tool_use` request. Tools built this way are called user-defined client tools.